Wrench Board, the electronics repair tool that placed second in the Built with Opus 4.7 hackathon, was prototyped in Claude Design. Alexis Chapellier separated the app's responsibilities into design, schematic ingestion, boardview and diagnostic agent, and for each one produced first a spec and then a plan. He executed in Claude Code's multi-agent mode. He benchmarked at every step by running five or six agents in parallel during debugging, with one dedicated agent per domain.